**`anthropics/anthropic-sdk-rust` issues**

The GitHub repository `anthropics/anthropic-sdk-rust` is where feedback on the Anthropic SDK for Rust is collected. Anthropic invites users of the public beta `anthropic` crate to file an issue there for suggestions, bug reports, feature requests or general thoughts. A new issue is opened at https://github.com/anthropics/anthropic-sdk-rust/issues/new, and the same route serves all four kinds of feedback.